A developer at a procurement-software company wrote a small watchdog that was meant to halt the purchase-order agent when its sessions go badly wrong. He would rather not maintain it.

Risk detection in self-hosted Claude Managed Agents offers automatic pause for this. Only an administrator can turn it on, so a `developer` or `user` account has to ask one.

Specific rules decide which sessions count toward a pause. A session rated **High risk** counts if it was created in the last 24 hours, which means a high-risk session from last week is flagged but doesn't count. A session that an administrator dismissed doesn't count either.

When risk detection pauses an agent, it sends an email, so the team hears about it without a separate alerting script. Only an administrator can resume an agent that was paused this way.